# Troubleshooting variance commentary in Claude Cowork

**The Finance plugin isn't available to me.**
Your admin may manage plugins and may not have made it available yet. The plugin brings `/variance-analysis` and seven other close-week skills, but variance commentary doesn't depend on it. A plain prompt in Cowork does the job.

**The narrative explains lines nobody cares about.**
Add a materiality threshold to the prompt. A cutoff like "10% or $50K" focuses the commentary on what matters and leaves out the rest.

**It reads like an audit document.**
Name the audience. If the prompt says the commentary is for leadership, Claude trades line-level detail for interpretation.

**The draft doesn't sound like our team's commentary.**
Drop last quarter's commentary into the working folder, the folder Cowork reads from and writes to. Cowork follows the structure and voice of that example.

**I can't tell which explanations need checking.**
Add "flag any line where the driver isn't clear from the data" to the prompt. You then know where to investigate ahead of the review.

**I want Cowork to use our systems directly.**
That is what connectors do. Go to **Customize → Connectors** in Cowork to set them up. Permissions and access remain under your control.

**The CFO's copy shows old numbers.**
A document captures one moment. Ask Cowork for an artifact that reads through a connector:

```
Publish that variance analysis as an artifact for leadership. Have it read the actuals through a connector so it shows the latest numbers each time it opens.
```

The result is a link the CFO can open any time.

**A viewer of the artifact has to connect an account.**
This is expected. Everyone who opens the artifact connects their own account.